**Our Claude Enterprise MCP tunnel ran on two clusters and a Compose host. I deleted the credentials on one cluster. Isn't that enough? We also have a backup copy.**

It isn't enough. The last step of removing a tunnel is deleting the stored credentials on every install, so the second cluster and the Compose host still need it. The purpose is to keep a new install from using the certificate authority (CA) again.

For each install, use its own cluster context, name and directory. Helm installs hold the credentials in Kubernetes Secrets, and Docker Compose installs hold them in `data/`. As for the backup, delete it too when no install uses the CA.